Marisol runs a small pottery studio and wants a website for her class schedule. She already has a Cloudflare account, and she would rather work on the site and the account from her conversations with Claude than move back and forth between separate windows.

The Cloudflare connector fits her case. It is listed in the Claude marketplace on claude.com with the description "Build websites and applications, and manage your Cloudflare account," which covers both things she is after. The connector lets a user work with the whole Cloudflare API from Claude. An API is the programmatic interface through which software reads and changes things in a service, here Cloudflare. To get the connector, Marisol goes to its marketplace listing at https://claude.com/marketplace/plugins/cloudflare-connector and selects "Add to Claude."